**Where employees take their Claude questions**

An employee who cannot get access to Claude needs the IT helpdesk, while a developer stuck on Claude Code needs a channel reserved for developer questions. General questions and tips belong in a dedicated Slack or Teams channel. People who want live help can visit office hours held every week by power users or champions (keen early adopters), and best practices get shared at user group meetings once a month. Together these five routes make up the internal support channels that Anthropic advises Claude Enterprise administrators to establish and keep running.